**Claude Tag weekly pipeline digest**

The weekly pipeline digest in Claude Tag is a standing report posted to the team's Slack channel every Monday. One message sets it up:

```text
@Claude every Monday at 9am, post a pipeline digest: deals that moved stage last week, deals stalled more than two weeks, and renewals due in the next 30 days.
```

Like the other deal-state prompts, it depends on the channel having a Go-to-market connection such as Salesforce, HubSpot or Gong.